**Builders and everyday staff on one server**

A veterinary clinic group has three engineers who build an appointment-follow-up agent and forty receptionists who use it. A developer has begun writing a home-made permissions table in front of the server to tell the two groups apart.

Self-hosted Claude Managed Agents has a built-in way to separate callers inside one deployment. He turns on single sign-on, so that people present tokens from the clinic's identity provider, and he maps groups to the `developer` or `user` role. The server API key, which reaches every environment, stays with administrators.

One limit remains. Roles restrict only the requests that a caller makes with their own token. Code that an agent runs can call the server with any credential that its sandbox holds, so a role doesn't constrain a session whose sandbox contains a more powerful credential.